**Q: I assumed a database restore on self-hosted Claude Managed Agents only touches database rows, so the files my agents made are safe. Right?**

No, files are at risk too. Restoring a backup throws away everything that clients wrote from the moment the backup started, and two kinds of files are affected:

- **Workspace files.** Any session created since the backup loses the contents of its `/workspace` directory unless you copy those files.
- **Files API outputs.** Outputs written after the backup are gone once you restore.

Timing matters for the Files API outputs. Download the ones that you want to keep while the new release, meaning the one you're rolling back from, is still running. If you're restoring without changing releases, that means the release you currently run.